**The standalone Claude logo file**

Supplied for buttons that aren't built with HTML, `claude-logo.svg` is an SVG with viewBox `0 0 24 24` and a path filled with `#D97757`:

```xml
<svg xmlns="http://www.w3.org/2000/svg" viewBox="0 0 24 24" width="24" height="24">
  <!-- one path with fill="#D97757"; path data omitted here -->
</svg>
```

A mobile or desktop app uses it in its Claude button for Claude Platform OAuth, a beta that can change. That button takes the HTML button's colors and sizes. If it is resized, they scale together in the same way: everything follows the font size except the border and focus outline.